A food-truck inventory assistant keeps a hand-written list of pauses that mean "keep watching," and the list has grown by guesswork. The developer wants a definitive rule.

In Claude Managed Agents, each `session.status_idle` event carries a `stop_reason.type` with one of four values:

- `requires_action`: the agent is waiting on the client. Answer it and keep reading.
- `end_turn`: normal completion. Exit.
- `retries_exhausted`: terminal failure. Exit.
- `budget_reached`: paused at the spend cap. Exit unless you intend to change or remove the budget.

Inside a TypeScript SDK `for await (const event of stream)` loop, the idle check is short:

```ts
if (event.type === 'session.status_idle') {
  if (event.stop_reason.type === 'requires_action') continue
  break
}
```

The loop also breaks on `session.status_terminated`. On a self-hosted sandbox, a `requires_action` idle with no pending call to answer means the worker failed, and the client should surface that instead of continuing forever.